Checking that content is accurate, recording what part AI had in producing it, and upholding academic integrity are three practices for educators who develop courses with AI assistance. Claude Academy's "AI Fluency for educators" course groups them under one of the four Ds of the AI Fluency Framework. That D is Diligence; the remaining three are Delegation, Description, and Discernment.